**Listening in the right place for cost**

*I open one SSE connection per worker thread in a multiagent Claude Managed Agents session and never connect to the session itself. Is that enough to catch the usage snapshot?*

No. Child threads' own streams do not carry `session.usage`, the event that snapshots cumulative usage and cost. It shows up in two places: the session stream (`GET /v1/sessions/{id}/events/stream`) and the session's events list (`GET /v1/sessions/{id}/events`). Add a reader on one of them. The session stream has a practical benefit when a budget is set: when work hits the cap, `session.usage` arrives immediately before `session.status_idle` with `stop_reason: budget_reached`, so you have that work's final cost without an extra fetch.